Workload authorization grants (beta) in self-hosted Claude Managed Agents obtain OAuth access tokens that agents present to MCP servers. An MCP server can use each token that it receives, and it can pass the token on. It can also write a token into a tool result, which joins the session history. List only MCP servers whose operator you trust.